A practice or client that someone cannot see in the Dext app stays out of their view when they ask Claude for accounting data as well. The reason is that access is governed by the permissions the user already holds in Dext. This is how the Dext connector, listed on the Claude marketplace, determines what each user may see.